An AWS role connection in Claude Tag's federated agent access lets Claude reach a resource in another AWS account when the role's permissions policy and that resource's policy both allow it. To keep the role inside your organization, name your own resources in the policy or add an `aws:ResourceOrgID` condition. For S3, you can also allow only your bucket's host, such as `example-reports.s3.us-west-2.amazonaws.com`.